# Hash or model instance: two ways to write a text block in Ruby SDK v2

Ruby SDK v2 for the Claude API (API version 2026-10-21) accepts Managed Agents request data either as hashes or as model instances, and the two treat a required one-value `type` differently.

## Hashes spell it out

A hash has no class to supply a default, and hash requests are the same as before the upgrade. Sending a user message to a session needs `type` at two levels, on the event and on its content block:

```ruby
client.beta.sessions.events.send_(
  session.id,
  events: [{type: "user.message", content: [{type: "text", text: "Hello Claude!"}]}]
)
```

## Instances fill it in

On a model class the field is declared as a constant, as it already was on `Anthropic::TextBlockParam`, and the `type:` keyword has a default:

```ruby
Anthropic::Beta::Sessions::BetaManagedAgentsTextBlock.new(text: "Hello Claude!")
```

The method `client.beta.sessions.resources.add` likewise defaults its `type:` keyword, so callers can drop it.

## What the type checkers see

Strings are fine in the hash above, but Sorbet refuses `.new(type: "text")` on an affected class. The field is a `Symbol` in v2. The alias `Type::OrSymbol`, which had admitted a `String`, disappeared with the enum module, and so did `Type::TaggedSymbol`. Write `:text` or leave the keyword off. Under RBS, the per-class `type_` alias is gone and the field's type is the literal itself, such as `:text`.

## Reading events back

Symbols also replace the deleted constants. A check against `Anthropic::Beta::Sessions::BetaManagedAgentsAgentMessageEvent::Type::AGENT_MESSAGE` turns into `event.type == :"agent.message"`. Optional fields are exempt from all of this: `Anthropic::Beta::BetaManagedAgentsGlobToolConfigParams` still has an enum for its `type`.